A status code does not always have the last word on retries in the beta Anthropic Rust SDK. A 5xx response is retried by default, yet one that includes `x-should-retry: false` is not, because the SDK follows that header, `true` or `false`, in place of the status. Once a retry is going ahead, its timing comes from a short exponential backoff unless the response names a wait in the `retry-after` header.